An early adopter at a crossword-puzzle publisher connected Claude to its clue database some time ago. Now its developer wants to note when the token expires, opens the connection's page in claude.ai, and can't find any list of tokens.

A missing **Connect tokens** section is one sign that an MCP tunnel is a research preview tunnel. The other signs are a **Beta** badge and **Beta token** on the page, and any one of the three is enough. An Owner or Primary Owner can look by opening the tunnel's page from **Organization settings > Tunnels**.

A research preview tunnel has its own upgrade guidance, "Upgrading from research preview", and the developer reads it before starting the Claude Enterprise expiry and renewal procedures. Only a leaked credential takes precedence: respond to a leak first, on research preview tunnels too.